A property-management platform runs a cleanup script that marks a credential "never used" when no access events turn up for it. The developer also plans to close an exposed-secret ticket on the same evidence.

The Compliance API's Activity Feed cannot support that conclusion. Querying with `activity_types[]=compliance_api_accessed` and matching `actor.api_key_id` shows recorded use of a key. However, some Compliance API calls produce no activity at all, and that includes calls that succeed. A match is evidence of use, while an empty result leaves the question open.

The script should label such keys "no recorded access" and leave out any claim that they were unused. For the exposed Compliance Access Key or Admin API key, the full response still applies whatever the feed shows: delete the key immediately and rotate any downstream credentials it could reach.